The Engineering plugin in Anthropic's knowledge-work-plugins repository defines seven connector categories. Each has a placeholder, a name prefixed with two tildes that plugin files use for whichever tool the user connects in that category:

- Chat: `~~chat`
- Source control: `~~source control`
- Project tracker: `~~project tracker`
- Knowledge base: `~~knowledge base`
- Monitoring: `~~monitoring`
- Incident management: `~~incident management`
- CI/CD: `~~CI/CD`

The plugin's CONNECTORS.md file sets these out in a table alongside included servers and other options.